`web_fetch` traces where a URL came from in multiagent sessions of Claude Managed Agents (beta). A URL supplied by another agent is openable only if it reached that agent through an accepted source, such as a user message or a web search result's address. The result of a direct custom tool call is one of those sources, even if Claude wrote its text, for example when the tool repeats its input. Results marked `is_error: true` are excluded.